**`AccountBriefing` in the agent-sdk-workshop**

`AccountBriefing` is the example schema that Anthropic's agent-sdk-workshop gives for structured output, meaning schema-validated JSON, from its account-intelligence agent built on the Python Claude Agent SDK. It is a dataclass with six fields. Three are strings without defaults, two are lists of strings that default to empty, and `recommended_play` defaults to an empty string. Comments list the intended values for `health` and `confidence`.

```python
from dataclasses import dataclass, field

@dataclass
class AccountBriefing:
    account_id: str
    health: str              # "healthy" | "at-risk" | "upsell-opportunity"
    confidence: str          # "high" | "medium" | "low"
    positive_signals: list[str] = field(default_factory=list)
    risk_signals: list[str] = field(default_factory=list)
    recommended_play: str = ""
```